**`tools.agent_toolset_20260401.configs` in `anthropic_beta_bedrock_agent`**

`configs` is the list of per-tool configuration overrides inside `tools.agent_toolset_20260401`. It belongs to `anthropic_beta_bedrock_agent`, the Anthropic Terraform provider's resource for a Managed Agents agent on Amazon Bedrock. Its entries can configure eight tools, and each tool has its own optional block: `bash`, `edit`, `glob`, `grep`, `read`, `web_fetch`, `web_search` and `write`. The following `tools` value overrides two of them:

```terraform
tools = [{
  agent_toolset_20260401 = {
    configs = [
      { edit = { enabled = false } },
      { glob = { enabled = true } }
    ]
  }
}]
```